**I'm new to this. Where do I actually get the Claude app for my Android phone?**

You download it on Google Play. That is the way Anthropic says to get started with the Claude Android app, which it announced on July 16, 2024. According to that announcement, the app is free and accessible with all plans, including Pro and Team. Once you have it, it works just like Claude on iOS and the web, so you can continue conversations across those platforms.